**Threat model note: what a source address proves about a webhook from Anthropic**

*System.* An endpoint on our network receives webhooks from Anthropic. Anthropic opens these connections, so the relevant list is its outbound IP addresses. The term is from Anthropic's point of view; on our side the requests are incoming. Anthropic's inbound addresses matter only when we connect to the Claude API, Claude Console or claude.ai.

*Control under review.* An IP allowlist in front of the endpoint.

**What it must admit.** A webhook can come from `160.79.104.0/21` or from `153.61.216.0/21`, so both belong on the list. Connectors, inference hooks and Git host traffic use the same pair. Anthropic's mapping of traffic types to ranges is not exhaustive, so a new integration needs its own check.

**What it establishes.** A matching address shows that the request passed through Anthropic.

**What it leaves open.** It says nothing about which customer caused the request, because all Anthropic customers share the outbound addresses. Traffic triggered by another customer would pass the same filter. The allowlist therefore can't be our only access control, and the endpoint needs a second check that identifies the sender.

**Rejected alternative.** Matching the TLS fingerprint (JA3 or JA4) was proposed as that second check. A software update at Anthropic can alter the fingerprint at any time, so these requests shouldn't be identified that way.

**Stability.** The fixed addresses don't change without notice, which makes them reasonable to write into firewall rules. Their coverage has a limit: on Claude Platform on AWS and on some other clouds and regions, certain calls come from unlisted addresses that can change. For those calls, a miss on the allowlist doesn't show that the request came from someone other than Anthropic.